`grant_required` in `error.details.error_code` means Anthropic hasn't approved your organization for customer-owned storage, part of Enterprise Frontier Safeguards (beta). It is one of three access-related codes the Admin API can return when you register a Google Cloud External Storage, Anthropic's record of your bucket. `organization_not_eligible` means Anthropic doesn't offer the feature to your organization, and the error's `message` gives the reason or directs you to your Anthropic account team. `provider_not_allowed` means the feature isn't available to your organization on Google Cloud Storage, which calls for contacting the account team.